`platform.claude.com` has been the home of the Claude Console since January 12, 2026. The move was part of Anthropic's Claude brand consolidation. The former address, `console.anthropic.com`, redirects automatically to the new one, so existing bookmarks and links to the Console continue to work.